**One scan error, two spellings**

Seeing `scan-did-not-finish` in one Plugins API response and `scan_did_not_finish` in another does not point to two different errors. Both are the same `reason` on a plugin version's `errored` content scan, and `scan_invalid_archive` and `scan_unavailable` vary in the same way. The spelling depends on the request: the hyphenated forms go to requests that send the `ce-plugins-2026-09-01` beta.